An organization that already routes Claude Code to Microsoft Foundry through its own gateway does not need to work out a second URL for Claude Desktop on 3P, because one value serves both products. Whatever base URL is assigned to `ANTHROPIC_FOUNDRY_BASE_URL` for Claude Code can be entered unchanged, path included, in the desktop app's **Azure AI Foundry base URL** field. The configuration key behind that field is `inferenceFoundryBaseUrl`, available from version 2.110.0.